A regional sales manager at a logistics firm is told to keep everything about one customer account because of a lawsuit. He asks whether that includes voicemails, his paper notebook and the personal phone he uses for work calls.

If his notice came from the default template in the legal-hold skill of Anthropic's claude-for-legal litigation-legal plugin, all three are covered. That template, used when no house template is configured, applies the preservation obligation to seven kinds of places:

- Email, including sent, archived and deleted folders
- Slack/Teams/messaging platforms
- Shared drives and cloud storage
- Personal devices used for company business (BYOD)
- Paper documents
- Voicemails
- Calendar entries and meeting notes

His phone falls under the BYOD line because he uses it for company business, and his notebook counts as a paper document.